**Q: I added `RemoteTrigger` to my allow rules, yet Claude Code still asks permission whenever I use `/schedule`. Is my rule broken?**

No, that is expected. `RemoteTrigger` is the tool behind `/schedule`, the command for cloud scheduled tasks (research preview). In an interactive session in Manual mode, a permission prompt appears before Claude saves, changes or runs a scheduled task, and it appears even when your allow rules include that tool.

To stop the prompts, switch to auto mode. The tradeoff is who decides: in auto mode a classifier model, instead of you, allows or blocks most actions.